Nothing on the server cuts a wait short when a job overruns. Say your request to `claude-opus-5-6` declares a 300-second limit and the model calls `wait` while a report is being generated:

```json
{ "type": "wait_20261101", "name": "wait", "max_wait_seconds": 300 }
```

Your code holds that call, and your code must stop holding it once the limit is reached. With async tools, the Claude Messages API only passes the limit along so that Claude knows it. Enforcement of `max_wait_seconds` on the wait tool belongs to the application.